**Q: "How defensible is X?" seems like the obvious thing to ask about a target. I assume it belongs in the open questions of the S&P Global Corp Dev tear sheet?**

It doesn't. The Corporate Development (Corp Dev) template of the S&P Global plugin's tear-sheet skill, in the anthropics/financial-services repository, cites that exact question as a bad example, alongside "What is the long-term market opportunity?" Its reasoning is that these are analyst questions, not diligence items. The open-questions bullet, part of Integration Considerations, is meant for what a corp dev team must diligence before bidding, so the template steers it toward concrete items such as change-of-control provisions in key contracts or outstanding litigation.